A real-estate listing writer streams replies in its web editor but not in its overnight job, tags requests differently in each path, and only the web path marks content for caching. The same conversation can pass through both. A diff of consecutive requests lights up with differences, and the team wonders which ones threaten Claude's stored reasoning.

None of these do. Preserved thinking on the Claude API applies a prefix check to replayed `thinking` blocks, testing whether the preceding conversation is unchanged. Today, `metadata`, `stream` and `service_tier` sit outside the compared prefix. As for `cache_control` markers, they can be added, moved or removed anywhere in the request with no effect on the check.

The team can filter those four items out of the diff and study what remains, such as changed message text, for real edits.